Lena has taken over administration of @Claude from a colleague who moved to another team. Someone asks her to add a repository and a plugin to an existing bundle of settings, and she cannot find the screen for it.

The bundles are identity profiles, the named, reusable bundles of policy for @Claude, the agent that responds when tagged in a connected chat surface. The `config-guide` skill of the claude-tag-troubleshoot plugin gives the location where they are managed: claude.ai → admin settings → **Claude in Slack** → **Profiles**. Lena opens claude.ai, goes to the admin settings, chooses Claude in Slack, and then selects Profiles. The profiles managed there can bundle network rules, credentials, GitHub repository permissions, plugins and an optional instructions addendum, so both of her changes concern parts of a profile.